**Which Code w/ Claude Tokyo session dealt with tools versus skills versus subagents, and who ran it?**

That was the workshop "Tool, skill, or subagent? Decomposing an agent that outgrew its prompt," led by Karan Sampath of Anthropic at Code w/ Claude 2026 Tokyo. The agenda placed it in the afternoon, from 14:00 to 14:45 Japan Standard Time, so it had a 45-minute slot. It was listed as a Workshop, separate from the talks on the Founder stage and the Builder stage. Its central question was where a given piece of an agent's logic belongs: in a tool, in a skill, or in a subagent.